`deal-team-summary` produces the exec-tier brief that aggregates diligence extraction findings in Anthropic's corporate-legal plugin (claude-for-legal repository), and the closing-checklist skill treats it as an input in Mode 2, its ingest-from-diligence mode. The skill reads the latest summary in the deal folder and reconciles its closing-action items against the checklist, appending any pre-closing action not already listed. It does this because the brief sometimes surfaces an item that a mechanical read of the individual extraction memos would miss, such as a §280G cleansing vote rolled up across multiple employment agreements or a composite consent package.